**Q: If I decline the save, I assume the drift analysis file will carry a note saying the risk analytics were skipped?**

It won't. Under the portfolio-rebalance-review skill in Anthropic's Claude for Financial Advisors plugin, the written file stays silent when analytics are left out for lack of agreement. No figure is marked pending, no gap line appears, and no substitute figure is computed. The Data Note, the Executive Summary and the memo don't mention the omission. The skill's reasoning is that such a line tells whoever reads the file that something is still owed when nothing is. The only explanation is one line in chat, in Step 6's close, which tells the advisor that the analytics run only on a saved portfolio and what saying yes would do.